"Show the machinery (curl/`ant`), don't hide it" is a design rule for a skill that helps people build agents on Claude Managed Agents. Under it, the curl and `ant` commands stay visible to the user. That user is defined as a self-directed technical founder at work inside Claude Code. The rule appears among the key decisions in the CLAUDE.md of anthropics/launch-your-agent, and it governs the launch-your-agent skill.